Before approving a new AI vendor, a procurement officer at a publishing house likes to see which established companies went first. Her engineers propose using Anthropic's model through the company's Amazon cloud account, and she asks for names and a timeline.

Anthropic supplied both in its announcement of September 28, 2023, which made Claude generally available on Amazon Bedrock, the fully managed service that gives Amazon Web Services customers access to foundation models. The company said it had announced its integration with Amazon Bedrock in April, and that since then Claude had seen "strong organic adoption" from leading enterprises including LexisNexis, Lonely Planet and Ricoh USA. The officer can record three names, and a period running from April to late September, before general availability. She should also note that the description of adoption as strong and organic is Anthropic's own claim.